Compensation is the part of the job-post-builder offer letter template, in Anthropic's Small Business plugin, that states the starting base salary. The figure is given as an annual salary or an hourly rate, paid bi-weekly, semi-monthly or monthly under the company's standard payroll schedule. In the template's field reference, a table describing each placeholder, the entry for `[ANNUAL SALARY OR HOURLY RATE]` reads "Confirmed comp — verify with HR".